**Controlling a recording versus polling its status in Zoom Contact Center**

Two Zoom Contact Center API endpoints deal with an engagement's recording under similar paths but different tags. Controlling the recording takes PUT `/contact_center/engagements/{engagementId}/recording/{command}`, with "recording" singular, and falls under Call Control. Checking its status takes GET `/contact_center/engagements/{engagementId}/recordings/status`, with "recordings" plural, and falls under Engagements. In the Zoom plugin's rest-api endpoint inventory (anthropics/knowledge-work-plugins), the polling operation is named `EngagementRecordingStatus`.